A soft neutral background in `#f5f3ed` (Cream), a bright floral accent in `#f9a620` (Marigold), an earthy warm tone in `#b7472a` (Terracotta) and a rich natural green in `#4a7c59` (Fern Green) make up one garden-inspired color scheme. These four hex colors are the whole palette of Botanical Garden, a theme that Anthropic includes in the theme-factory skill of its anthropics/skills GitHub repository.